An order-queue service at a print shop lives on a single Linux machine, while its sister company, a sign maker, applies raw manifests to a Kubernetes cluster. One freelance developer has been asked to connect Claude to both and needs to know where each install begins.

A new install of the tunnel stack, the software deployed for an MCP tunnel in Claude Enterprise, follows one of two setup paths from its start:

- **Helm**, which also covers Argo CD, `kubectl apply` and Kustomize.
- **Docker Compose**, which deploys on a Linux host.

The print shop takes the Docker Compose path. The sign maker takes the Helm path even though it doesn't run Helm, because `kubectl apply` is included there. That method, like Kustomize, requires your own server certificate, so the sign maker creates the certificate authority (CA) and also issues and renews the certificate for the stack's proxy.